# Choosing how to show your organization's text in Claude Desktop on 3P

An administrator of Claude Desktop on third-party (3P) has several ways to put the organization's own words in front of users. The choice depends on where the text should appear and on whether you're willing to install a program on each device.

**Text that a program produces, next to where people type.** Use the status line. It's a single line, such as budget used or a data-handling label, that sits above the message box in the Claude and Code tabs. You install a program on the user's device, Claude Desktop runs it, and the first line that the program prints is what the user sees. The feature needs Claude Desktop 4.4212.0 or later, and it stays off until you set the `sessionStatusLine` key.

**A notice across the top of the app window.** Set the `banner` key. No program has to be installed for it.

**A message that each user can close.** Set the `organizationAnnouncement` key, which shows the message on the start screen or in a dialog.

| Need | Key | Where it appears |
|---|---|---|
| One line from your program | `sessionStatusLine` | Above the message box |
| Notice with no program | `banner` | Top of the app window |
| Message users can close | `organizationAnnouncement` | Start screen or dialog |

Check one side effect before you pick the status line. If `inferenceModelPricingEnabled` is on and no status line is set, users see a built-in "Session cost (estimate)" line above the message box. On Claude Desktop 4.16336.0 or later, your status line takes that line's place, so have your program print the cost if users should still see it there.